**Q: Am I right that TikTok Ads is the only ad platform that the ad skill in Anthropic's Small Business plugin connects to natively?**

Yes. The `ad-manager` skill lists TikTok Ads as its native connection. Other ad platforms are reached through a Zapier connection made with the plugin's `build-connector` skill, which handles tools that aren't already listed for a skill. Canva is an optional connector.

You don't have to connect any ad platform to use it. The zero-connector fallback is CSV performance exports from your ad accounts, and the plugin's connector map, the reference that lists each skill's required and optional tools, describes that route as "the common path today."